Changing one field of an AI system's record in an EU AI Act inventory follows a fixed sequence: the current record appears, the user is asked what to change, a single field is updated, the change is confirmed, and then it is written. That is the `edit <id>` argument. Registering a new system uses `add`, assigning role and tier to an existing entry uses `classify <id>`, viewing everything about one entry uses `show <id>`, and `list` or an empty argument brings up the table. These five arguments belong to the ai-inventory skill of Anthropic's ai-governance-legal plugin, in the claude-for-legal repository.